An overnight job writes product descriptions for a furniture shop, asking a stronger model for guidance along the way. Some mornings the log shows a consultation with no advice, and the developer cannot tell what went wrong.

The job uses the Claude API's advisor tool (beta `advisor-tool-2026-03-01`), in which the request's model consults an advisor model. A failed consultation is reported inside the `advisor_tool_result` block: its `content` has type `advisor_tool_result_error` and carries an `error_code`. The seven possible values are `max_uses_exceeded`, `prompt_too_long`, `too_many_requests`, `overloaded`, `unavailable`, `execution_time_exceeded`, and `model_not_found`. The first appears when a request exceeds the tool's optional `max_uses` cap on consultations.

Logging the code identifies each failure. This Python loop runs over a `client.beta.messages.create(...)` response:

```python
for block in response.content:
    if (block.type == "advisor_tool_result"
            and block.content.type == "advisor_tool_result_error"):
        print("advisor failed:", block.content.error_code)
```